**`client.beta.sessions.events` read methods**

`client.beta.sessions.events`, in the beta namespace of the Python SDK, has two methods for reading Claude Managed Agents events:

```python
client.beta.sessions.events.stream()  # Server-Sent Events
client.beta.sessions.events.list()    # paginated polling
```

Arguments are omitted above. Both methods handle timeout and retry sanely, which makes them the preferred choice over raw HTTP. Anyone who writes a poll loop by hand instead becomes responsible for enforcing a wall-clock deadline in that loop.